To end a Pro, Max, or Ultra plan that you signed up for at claude.ai or in Claude Desktop (Mac, Windows, or Linux), begin in a logged-in browser session or the open desktop app. Your initials or name appear in the lower left corner, and clicking there opens a menu that contains "Settings." The "Cancel" button sits under Settings > Billing. Subscriptions bought in Claude for iOS or Claude for Android follow different steps.